The founder of a market-research startup wants each long agent run held to $25. His C# developer has started a token tally in a spreadsheet, planning to estimate spend and step in by hand.

Claude Managed Agents (beta) offers a session budget for this. In the Anthropic C# SDK it is the `Budget` property of `client.Beta.Sessions.Create`, with a `MaxListCost` that holds an amount and a currency:

```csharp
using Anthropic.Models.Beta.Sessions;

var session = await client.Beta.Sessions.Create(new()
{
    Agent = agent.ID,
    EnvironmentID = environment.ID,
    Budget = new() { MaxListCost = new() { Amount = "2500", Currency = "USD" } },
});
```

`Amount` is a string, and it counts cents. "2500" therefore means $25.00, while "25" would mean 25 cents and "500" means $5. The budget has to be part of this create call, because one can't be added once the session exists.